**Q: What survives a move from a cloud environment to a self-hosted sandbox in Claude Managed Agents?**

Five things carry over when you move the sandbox from Anthropic's infrastructure to your own in Claude Managed Agents (beta):

- The agent definition.
- The credentials your application uses, whether an API key, AWS credentials, or Google Cloud credentials.
- Your skills.
- Your MCP servers.
- Your memory stores.

The last item depends on the platform. On Claude Platform on AWS and Claude Models on Google Cloud (Anthropic managed), memory stores don't carry over, because only sessions in a cloud environment can use them there. The agent definition, application credentials, skills, and MCP servers have no such exception on those two platforms.